The SDK tracing page, `https://platform.claude.com/docs/en/manage-claude/opentelemetry/sdk.md`, gathers what is needed to set up OpenTelemetry SDK tracing on Claude Platform. It gives the install command for each language and the tracer provider setup. It also lists the two kinds of settings for this tracing form, which are SDK options and environment variables.